**Harder problems draw longer advice**

Difficult reasoning tasks elicit substantially more output from an advisor model than light ones do: roughly 4,200 to 5,900 tokens on average in Anthropic's hard reasoning test, against a typical 1,400 to 1,800 tokens for lighter work. A cost estimate that copies the larger range into an easier workload will overstate advisor output. The hard-task numbers were gathered to show the proportional savings from setting `max_tokens` on the beta advisor tool (`advisor_20260301`) in the Claude Messages API, and that ratio is what they should be used for.